**MCP and `.mcp.json` for organizations using Claude Code**

MCP is an open standard that gives Claude Code more information by connecting it to sources such as ticket management systems or error logs. The recommended arrangement for an organization is to have one central team configure the MCP servers. That team checks a `.mcp.json` configuration into the codebase, which lets all users benefit from the integrations.